**Drafting a design doc for a Claude Managed Agents rollout. What are the possible approval modes for tool calls, and which kinds of tools do they cover?**

The setting is `permission_policy`, and its `type` has three values. Under `always_allow`, the tool executes automatically. Under `always_ask`, the session pauses until your client approves or rejects the call. Under `auto`, the server evaluates each call and picks one of three outcomes: it runs the call, denies it, or pauses for your approval.

All three tool categories are covered: the prebuilt agent toolset (`agent_toolset_20260401`), MCP toolsets (`mcp_toolset`, which expose tools from connected MCP servers), and custom tools. For the design doc, note that your own application executes custom tools, so it must act on the permission outcome for those calls itself.